**A Claude Tag turn that stops for lack of credits**

If an organization's usage credit balance is too low to cover what was asked, Claude Tag ends the turn in Slack while keeping the session. Someone who manages the organization's Claude account (the admin, often a different person from the Slack administrator) then needs to enable or buy usage credits in claude.ai. Claude signals this case in the thread with a notice that begins "This request needs usage credits that aren't available".